An agent that diagnoses failed data-pipeline jobs runs on a mid-tier Claude model, and its owner dismisses stronger tiers after a glance at per-token prices.

Price per token is only part of the bill, because the number of tokens spent matters too. A stronger Claude model tends to use fewer tokens on the same task, so at a lower effort setting it can beat a weaker model on cost and on score together. Three limits apply. The direction of the token saving has been measured, but its magnitude is not fixed. The pattern was observed at list prices on ordinary-sized tasks. And it depends on the benchmark. The owner should therefore include stronger tiers at low effort in a model × effort staircase walk, a stepwise search across tiers and effort levels, and let the agent's own eval confirm or reject the pattern.